# How to preview a rollup rule's exact impact in TRES Finance

The `tres-rollup-review` skill, part of the TRES Finance plugin for Claude Code, measures which sub-transactions a rollup rule will claim. Its core step, Check 1 (exact impact), runs on every review and takes its count from the engine itself through this GraphQL query:

```graphql
query RollupPreview($rule: RollupRuleInputType!, $startDate: Date, $endDate: Date, $interval: Interval) {
  subTransactionRollupRulePreview(rule: $rule, startDate: $startDate, endDate: $endDate, interval: $interval) {
    subTransactionCount
    transactionCount
  }
}
```

Behind the query is the engine's real `query_sub_transactions`, with every filter of the rule applied server-side. Nobody has to rebuild the filters by hand.

**Step 1: supply `$rule`.** Hand over the candidate's rule object verbatim. It uses the same camelCase shape as the create mutation: `internalAccountId`, `assetId`, then `platform`, `balanceFactor` and `fees` written as enum names such as `OUTFLOW` or `ONLY`. Any `methodIds`, `subtxType`, `minAmount`, `maxAmount` or identifiers on the candidate go along too.

**Step 2: supply `$interval`.** The skill tells Claude never to leave it out. Its value is the candidate's own interval, `DAY` or `MONTH`. The interval governs how the boundary of the eligibility window is normalized, which is why a MONTH rule and a DAY rule can return different counts over the same data.

**Step 3: decide on dates.** Both `startDate` and `endDate` are optional and take the form `YYYY-MM-DD`. Omitting them previews the rule's full unbounded range.

**Step 4: read the two fields.** `subTransactionCount` is the number of matching sub-transactions, and `transactionCount` is the number of distinct parent transactions they belong to.